Teams whose agent already has a working custom tool can leave its definition alone when they want to message the agent during a slow call. The four keys stay as they were: `type` (with the value `"custom"`), `name`, `description` and `input_schema`. What changes is the session, because the capability is switched on when a session is created for the agent. This capability is called async tools, and it belongs to Claude Managed Agents, a beta product with the header `managed-agents-2026-04-01`.